The `user.` prefix appears on five of the six event types that an application can send to a Claude Managed Agents session: `user.message`, `user.interrupt`, `user.tool_confirmation`, `user.custom_tool_result` and `user.define_outcome`. They cover messages, interruptions, tool approvals, custom tool results and rubric-graded loops. The remaining type, `system.message`, has a different prefix and carries privileged system-level context that applies to the current turn and every turn after it.